**Q: We just created another organization in our Claude for Government tenant. I assumed the import from the web app starts off for every new organization. Is that still right?**

Not in every case. Release 2026.12.04.1 changed new organizations to start with the Claude for Government Web import turned on, provided the tenant already uses that import. There is one exception: the change doesn't apply if the tenant's members came from more than one organization in the web app. So check two things about your tenant: whether it already uses the import, and whether its members came from a single web app organization. If members of the new organization aren't offered the import, ask Anthropic to turn it on.